`tool_reference` blocks, the results that Claude Platform's tool search tool returns, are expanded automatically by the Claude API into full tool definitions. The API can do this because the developer sends every definition in the request's `tools` array, deferred ones included. After expansion, the model (Claude 4.5 or later) selects from the tools it has discovered and calls them.